Which calls do the zero data retention and HIPAA statuses of Claude Platform data residency actually cover? Both statuses are "Eligible", with the zero data retention one restricted for Covered Models, and both are tied to a specific kind of request: a Messages API call that states its inference geography. In concrete terms, that is a request to the `/v1/messages` endpoint that includes the `inference_geo` parameter, which only select Claude models accept.